When an organization has reached its limit of active API keys, the Claude API signals it with an HTTP 400 status. A client can recognize the case by looking at the `details` field, which holds an object of type `OrgAPIKeyLimitExceededErrorDetails` with an `error_code` field. The code for this organization-level limit is `org_api_key_limit_exceeded`, and a separate code exists for the workspace-level limit.